`event_start.event.id`, `event_delta.event_id`, and the `id` of the buffered `agent.message` always hold the same value within one Claude Managed Agents preview (event deltas, beta). The first announces the message, the second appears on every text fragment, and the third is on the final record.

```text
event_start     {"event": {"type": "agent.message", "id": "sevt_01abc..."}}
event_delta     {"event_id": "sevt_01abc...", "delta": {"type": "content_delta", "index": 0, "content": {"type": "text", "text": "..."}}}
agent.message   {"id": "sevt_01abc...", "content": [...]}
```